The `ANTHROPIC_AUTH_TOKEN` variable is where the `ant` CLI and eight Anthropic SDKs (Python, TypeScript, C#, Go, Java, PHP, Ruby and Rust) find the access token for customer-owned storage requests. On Claude Platform, these Admin API requests belong to the Enterprise Frontier Safeguards beta, and the token must have the `org:admin` scope. The variable takes effect only while `ANTHROPIC_API_KEY` is unset, since the API key is sent when both exist.

```bash
export ANTHROPIC_AUTH_TOKEN="<your org:admin access token>"
unset ANTHROPIC_API_KEY
```